**Q: If someone uses a skill that isn't attached to any plugin, it lands in the `third-party` row of the plugin report as a catch-all, right?**

No. Skill use recorded without any plugin appears in no row of the Claude API's `/plugins` analytics endpoint (`GET /v1/organizations/analytics/plugins`). The `third-party` row doesn't collect it, because that bucket is only for plugins whose name the reporting client did not provide.

The omitted usage can include skills enabled on a member's account when they're used outside the Cowork and Claude Code sessions that the Claude desktop app adds skills to. Adding up plugin rows therefore won't give you skill usage. Use the `/skills` analytics endpoint to track it.